Marcus is a product manager who writes no test scripts. Before a release he wants to check that the signup page works on an actual phone and is usable by people with disabilities, and he would like to ask for that in ordinary sentences.

According to its listing, the BrowserStack plugin for Claude supports testing from plain English prompts. Those prompts can create test cases and runs, launch sessions on real browsers and devices, run accessibility and visual checks, pull failure logs, and get AI root cause analysis, an AI account of the underlying reason a test failed. Marcus could type a request to launch a session on a real device and run an accessibility check on the signup page, then ask for the failure logs and root cause analysis if something breaks.